A team reviewing its Claude API spend may notice charges from startup calls that produced no text at all. Those calls billed zero output tokens, but storing a prefix that was not yet in the prompt cache costs a cache write, just as it does for a request that gets an answer. This is the price of pre-warming with `max_tokens: 0`. The response field that reveals whether a given call wrote to the cache is `usage.cache_creation_input_tokens`.